# Lab exercise: product listings in Rust with Claude Opus 5.6

**Goal.** Turn a free-text product description into a Rust struct with the Claude Rust SDK and JSON outputs, the structured outputs feature that makes Claude's reply follow a schema.

**Setup.** Run this in your project. The feature flags matter: `anthropic/schemars` enables the `schemars` feature of the `anthropic` crate, and `serde/derive` enables the `derive` feature of `serde`.

```
cargo add anthropic schemars serde --features anthropic/schemars,serde/derive
```

**Program.**

```rust
use anthropic::{
    Client,
    types::messages::{MessageCreateParams, MessageParam, Model},
};
use schemars::JsonSchema;
use serde::Deserialize;

#[derive(Debug, Deserialize, JsonSchema)]
struct Listing {
    title: String,
    color: String,
    in_stock: bool,
}

#[tokio::main]
async fn main() -> anthropic::Result<()> {
    let client = Client::from_env()?;
    let question = MessageParam::user(
        "Extract the listing: our green canvas backpack is back on the shelves.",
    );
    let params = MessageCreateParams::builder()
        .model(Model::ClaudeOpus5_6)
        .max_tokens(1024)
        .messages([question])
        .build();
    let response = client.messages().parse::<Listing>(params).await?;
    println!("{:?}", response.parsed_output?);
    Ok(())
}
```

**Question 1. Where does the schema enter the request?**
Through the type named in `parse::<Listing>`. Because `Listing` derives `JsonSchema`, the SDK can transform its schema and send it as `output_config.format`. `Deserialize` supports the return trip, and the value appears in `parsed_output`.

**Question 2. The storefront shows at most 40 characters of `title`. Will the API guarantee that?**
It will not. String lengths, along with some nonstandard keywords, go unenforced, so the program must test the title itself. Strict tool use inputs need the same checks.

**Question 3. What should you expect if `Listing` grows into a very large type?**
Two things. The generated schema must stay within what structured outputs support, which is standard JSON Schema subject to its limitations and the complexity limits. Latency can also rise, since the API compiles the schema before Claude runs.